Four ports are published when the Anthropic Computer Use Demo runs in development: 5900 (direct VNC), 8501 (Streamlit only), 6080 (desktop view only) and 8080 (combined chat and desktop). The container also receives the exported API key as an environment variable and a mount of the host's `$HOME/.anthropic` directory, and the image is started with `-it`. All of these are options of the development `docker run` command in the `computer-use-demo` project of anthropics/claude-quickstarts:

```bash
export ANTHROPIC_API_KEY=%your_api_key%
docker run \
    -e ANTHROPIC_API_KEY=$ANTHROPIC_API_KEY \
    -v $(pwd)/computer_use_demo:/home/computeruse/computer_use_demo/ \
    -v $HOME/.anthropic:/home/computeruse/.anthropic \
    -p 5900:5900 \
    -p 8501:8501 \
    -p 6080:6080 \
    -p 8080:8080 \
    -it computer-use-demo:local
```